A data engineer loading plugin usage into a warehouse expected an identifier in the ID column and found strings like `serena@claude-plugins-official` instead. Her lookups against the Plugins API match nothing.

This is how the Claude API's Get Plugin Usage endpoint (`GET /v1/organizations/analytics/plugins`, `read:analytics` scope) currently behaves. `plugin_id` repeats the value of `qualified_plugin_name`, the plugin and marketplace name, and does not hold the plugin's ID. The ID that the Plugins API uses for the organization's own plugins is in `organization_plugin_id` today.

A future API version will change this: `plugin_id` will return the plugin's ID, taking over the value now found in `organization_plugin_id`. For now she reads names from `qualified_plugin_name` and IDs from `organization_plugin_id`, and she notes that `plugin_id` will mean something different in that later version.